`rbac_role_permission_removed` and `rbac_role_permission_added` are role permission change activities, and they are how a Claude Enterprise organization's Activity Feed logs edits to the Inference hooks exclusion list, the roles left out of AI security server inspection. Making such an edit takes identity management permission. Separately, the feed records changes to the **Inspect** setting and to the set of inspected roles.